# Briefing for new engineers: who holds agent sessions, telemetry and customer profiles on Claude Platform

Three Claude Platform capabilities produce data that outlasts a single model call. This briefing says where that data ends up and how each capability is rated for HIPAA readiness and for zero data retention (ZDR), which exists as Legacy ZDR and as the beta Enterprise Frontier Safeguards arrangement (EFS ZDR).

**Claude Managed Agents** uses `/v1/agents`, `/v1/sessions` and `/v1/environments`. A session is a stateful resource, and its transcript remains until you delete it. Managed Agents, including every sub-feature, is not HIPAA eligible. It is not ZDR eligible either, with one exception: self-hosted Managed Agents under Legacy ZDR. Anthropic's Managed Agents service runs sessions only in some workspaces when EFS ZDR applies or Anthropic Human Review is off.

**OpenTelemetry export** hands data to a service that you pick. The export is ZDR eligible, but each span is only as eligible as the feature that generated it. Spans from the SDK pass from your environment directly to your exporter. After delivery, the receiving service holds the data outside Anthropic and applies its own retention and access controls. The feature is not HIPAA eligible, although HIPAA organizations can export metadata.

**User profiles** live at `/v1/user_profiles` and describe your end customers. They contain metadata only, without prompts or outputs. Neither ZDR nor HIPAA readiness covers them, and what you send is retained under standard policy until the profile is deleted. HIPAA-enabled organizations are allowed to use the API, but protected health information (PHI) must stay out of the profile data.